Austin Lau of Anthropic advises people new to Claude Cowork to begin with a real task they know well. He gave his reasons in June 2026: on familiar work, a user sees immediately where Claude is strong and where it needs context from them, and the user already knows what "good" looks like for that task. It is the fourth of his five steps for a first session.